An intern has been asked to write the file that tells Claude's CI job how to start the team's tool server. She knows that the server runs with Node and needs a key, but she does not know how to lay out the JSON.

The README of the Claude Code Base Action (`anthropics/claude-code-base-action`), which runs Claude Code in GitHub Actions, gives the format that an MCP config file should follow:

```json
{
  "mcpServers": {
    "server-name": {
      "command": "node",
      "args": ["./server.js"],
      "env": {
        "API_KEY": "your-api-key"
      }
    }
  }
}
```

The top-level object is `mcpServers`, and its keys are server names. Each server entry has a `command`, an `args` array and an `env` object. She replaces the placeholder values and points to the file with `--mcp-config` in the action's `claude_args` input.